Three tools, named `research___knowledge_search`, `research___knowledge_get_document` and `research___knowledge_get_image`, appear together on one Claude Marketplace listing. In each name, three underscores separate `research` from `knowledge`. They belong to the Capital Group plugin for Claude, which offers the firm's investment insights, articles and charts and requires a Capital Group Capital Ideas Pro account.